Before a Monday meeting, the manager of a print shop wants two things at once: the names of the customers who owe the most, and the full amount the shop is owed.

According to the QuickBooks report traps file in Anthropic's Small Business plugin, a skill needs two calls for this. A constrained aging call, one limited with something like `top_n`, answers "who are the biggest offenders," never "what is the total," because its summary counts only the rows returned. The steps are:

1. A constrained call for the names and the ranking.
2. A separate call for the total, using the balance-sheet A/R (accounts receivable) or A/P (accounts payable) line.

The balance-sheet line suits the second job because it is always the whole book and always small. For the print shop, which is asking about money owed to it, the A/R line is the relevant one.